Cobrief is a plugin listed in the Claude marketplace on claude.com. According to its listing, the plugin does two things for the people who add it to Claude: it lets them search European procurement data, and it lets them manage their tender pipeline. The listing sums this up in one line: "Search European procurement data and manage your tender pipeline."